**Q: I ran the matter command in regulatory-legal and was told that workspaces are off. Did my setup break somewhere?**

That message is not an error. The matter-workspace skill in claude-for-legal's regulatory-legal plugin tells Claude to begin by reading the practice-level CLAUDE.md, the practice profile. If `Enabled` under `## Matter workspaces` is `✗`, the skill does not run. Claude is instructed to explain the disabled state instead of raising an error, because that state is the expected one for in-house users, who have one client and work from practice-level context automatically. Someone who actually works across multiple clients is pointed to the following command and told to select a private-practice setting:

```
/regulatory-legal:cold-start-interview --redo
```